**Q: I keep hearing about Workload Identity Federation for the Claude API. What is it, in plain terms?**

Workload Identity Federation, usually shortened to WIF, is a way to authenticate to the Claude API without static keys. A static key is a long-lived API key that stays the same until someone replaces it. WIF swaps those long-lived API keys for short-lived tokens, and the tokens come from your own identity provider, meaning the system you already use to establish who or what is making a request. Anthropic's claude.com changelog announced the feature under the title "Authenticate to the Claude API without static keys" and lists it for the API account type.